**I'm writing my first MCP client, and the server just told me my protocol version is unsupported. Do I give up on that server?**

Not yet. In Model Context Protocol (MCP) revision `2026-07-28`, the `UnsupportedProtocolVersionError` that the server returned includes a `supported` list naming the versions it does handle. Your client SHOULD look through that list, choose a version that it also implements, and send the request again using that version. For example, if `supported` contains `2026-07-28` and your client speaks it, retry with `2026-07-28`. When nothing in the list is compatible with your client, the recommended behavior is to surface an error to the user.